**Q: Once my email and calendar are hooked up, does Claude Tag use them however it likes? And can I unplug one later?**

In a Claude Tag direct message (DM), Claude uses your connectors only for what you ask. Connectors are the links through which Claude reaches your tools, such as your calendar, email, and files. You can disconnect any of them from the connector settings of your Claude account. While a connector is in place, anything Claude does in that tool from your DM is done under your name, so review the action before you let Claude send or change something.